By the time a dynamic workflow run's `workflow_run.status_ended` appears in Claude Managed Agents (beta), each phase that the run started has been closed, including any that was still open as the run came to an end. A stream listener can miss this in one case: once the session has been archived, the stream carries neither the closing of the phase nor the run's end event. Listing the session's events retrieves both. The closing event to look for is `workflow_run.phase_ended`.